A brand manager at a large retailer oversees dozens of people who make decks and mockups, few of them trained designers. She asks whether she can stop each person from drifting to their own fonts and colors when they create visuals with Claude.

Claude Design, Anthropic's product for turning a description into a visual, has an admin role for larger teams that addresses this. A design system is the set of components, fonts, colors, and brand guidelines that Claude builds with. An admin can approve one standard design system and lock down edits, so the work can match company guidelines. Locking a team to that single approved system helps keep designs on brand no matter which user is making them.